Claude Managed Agents is a beta feature, and its beta header is `managed-agents-2026-04-01`. Four platforms offer it, each with beta status: the Claude API, Amazon Bedrock, Claude Platform on AWS, and Claude Models on Google Cloud (Anthropic managed). On Amazon Bedrock, some of the agent setup behavior works differently than it does elsewhere.